**Connecting a memory store to a session on Amazon Bedrock**

A developer using the Managed Agents beta on Amazon Bedrock may have a memory store, which is a named container for agent memories, and want it attached to a session. Take a store named "User Preferences" that was fetched with `GET /anthropic/v1/memory_stores/{memory_store_id}`. The link between that store and a session is made on the session's side, by way of its `resources[]` array.